Devon, an operations engineer, moved a video support tool so that it lives under a folder of the company domain instead of at the root. Now the request for a session token comes back as a web page full of markup, and the Zoom call never starts.

The Zoom plugin's UI Toolkit runbook in anthropics/knowledge-work-plugins addresses this under Confirm Deployment Paths. In basePath or subpath deployments, where an app is served beneath a URL prefix, it says to verify both API route URLs and asset paths. It also names Devon's exact symptom: if an API returns HTML instead of JSON, re-check the route mapping or the proxy. Devon should confirm that the token route and the Zoom UI Toolkit assets resolve under the new prefix, then inspect how the proxy forwards those requests.